Data handling for strict tool use, the Claude API setting `strict: true` on tools, centers on a grammar pipeline that caches one thing: the JSON schema. The cached schema lasts for up to 24 hours since it was last used. Prompts are not stored, and neither are Claude's outputs. For zero data retention (ZDR), the feature's eligibility is qualified, and restrictions apply to Covered Models.